# Rollout checklist: Claude Code ultrareview on Team and Enterprise plans

Ultrareview (`/code-review ultra`) is Claude Code's research-preview code review, in which reviewer agents run in a cloud session on Anthropic's infrastructure. An administrator on a Team or Enterprise plan can work through this list before announcing it to developers.

## Organization level

- [ ] Users have access to cloud sessions.
- [ ] Usage credits are turned on for the organization.
- [ ] Zero Data Retention is not enabled. An organization that has enabled it can't run ultrareview.
- [ ] The HIPAA configuration is not applied to Claude Code and Cowork. Where it is applied, ultrareview can't run.
- [ ] Customer-managed encryption keys (CMEK) are not in use, since they also rule ultrareview out.
- [ ] The **Allow self-hosted environments** setting is off. While it is on, Claude Code refuses to start ultrareview.

## On each developer's machine

- [ ] Claude Code is v2.1.321 or later. On these plans an older version still accepts `/code-review ultra`, but what it runs is a local review in the session.
- [ ] The developer is authenticated with a claude.ai account, which a cloud session on Anthropic's infrastructure requires. Anyone on an API key should unset `ANTHROPIC_API_KEY` or any other credential that takes priority over a `/login` sign-in, restart Claude Code, and then run `/login`.
- [ ] Feature-flag fetching is active. Ultrareview needs it, and Claude Code skips the fetch when an environment variable such as `CLAUDE_CODE_DISABLE_NONESSENTIAL_TRAFFIC` is set.